`quickdesign video subtitle`, the QuickDesign CLI's captioning command, assumes English (`en`) unless told otherwise, so `--language` must be given for non-English content. Any 2-letter or 3-letter ISO language code is accepted. For local files the command detects the duration automatically with `ffprobe`, but for remote URLs the duration has to be passed explicitly with `--duration-seconds <n>`.

```bash
quickdesign video subtitle ./final.mp4 \
  --style minimal \
  --language tr \
  -o ./final-tr-subbed.mp4 --wait
```